**Exporting cumulative metrics from Claude Code**

A monitoring backend may expect OpenTelemetry metrics with cumulative temporality, while Claude Code sends them with `delta` temporality unless told otherwise. Matching such a backend means changing one environment variable before starting Claude Code. Give `OTEL_EXPORTER_OTLP_METRICS_TEMPORALITY_PREFERENCE` the value `cumulative` in place of its `delta` default.

```bash
export OTEL_METRICS_EXPORTER=otlp
export OTEL_EXPORTER_OTLP_METRICS_TEMPORALITY_PREFERENCE=cumulative
claude
```